**Q: A colleague told me a FHIR R4 Patient doesn't strictly need a name or a birth date. Is that right?**

Your colleague is right, according to the resource examples reference in the `fhir-developer` skill of Anthropic's Claude for Healthcare plugin. It states that Patient has no required fields and that all elements are optional. Its sample still fills in `id`, `meta` (with `versionId` and `lastUpdated`), an `identifier` array of `system`/`value` pairs, a `name` with `family` and a `given` array, `gender` and `birthDate`:

```json
{
  "resourceType": "Patient",
  "id": "example",
  "meta": {"versionId": "1", "lastUpdated": "2024-01-15T10:30:00Z"},
  "identifier": [{"system": "http://hospital.example.org/mrn", "value": "12345"}],
  "name": [{"family": "Smith", "given": ["John"]}],
  "gender": "male",
  "birthDate": "1990-05-15"
}
```